A data journalist wants a Claude model that can both look things up online and run code on the figures she collects. She needs a way to confirm this for a model before she builds her workflow on it.

The Claude Models API answers with the `ServerToolsCapability` object, which describes web search and code execution tool support. It has a `supported` boolean and one entry per tool, each a `CapabilitySupport` object:

```json
{
  "supported": true,
  "code_execution": { "supported": true },
  "web_search": { "supported": true }
}
```

The values above are illustrative. An entry is true when the model supports at least one version of that tool, not necessarily every version. If her workflow depends on one particular version of the web search or code execution tool, a true value here does not confirm that this version is supported.